An engineering manager downloads her whole organization's Claude plugin usage and deletes rows by hand until only two plugins, as used in Claude Code, remain.

The `filter[]` parameter of the Claude API endpoint `GET /v1/organizations/analytics/plugins` does that narrowing for her. Each entry has the form `dimension:value`, such as `filter[]=rbac_group_id:{id}`. Repeating the parameter within one dimension means OR, and combining different dimensions means AND.

```
GET /v1/organizations/analytics/plugins?date=2026-05-12&filter[]=plugin_name:deploy-helper&filter[]=plugin_name:test-runner&filter[]=product:claude_code
```

This request selects either of her two plugins, and only their Claude Code activity. The supported dimensions are `plugin_name`, `product`, `rbac_group_id` and `user_id`, and any other dimension returns 400. A request can hold at most 100 `filter[]` entries, and it needs an API key with the `read:analytics` scope.